**Minimal Python for a long-running self-hosted Managed Agents worker?**

Import `EnvironmentWorker` from `anthropic.lib.environments`, authenticate an `AsyncAnthropic` client with the environment key as `auth_token`, and run `worker.run()` as an asyncio task. The key, generated in the Console, and the `env_...` ID come from environment variables.

```python
import asyncio
import os
from anthropic import AsyncAnthropic
from anthropic.lib.environments import EnvironmentWorker


async def main() -> None:
    environment_key = os.environ["ANTHROPIC_ENVIRONMENT_KEY"]
    environment_id = os.environ["ANTHROPIC_ENVIRONMENT_ID"]
    async with AsyncAnthropic(auth_token=environment_key) as client:
        worker = EnvironmentWorker(
            client,
            environment_id=environment_id,
            environment_key=environment_key,
            workdir="/workspace",
        )
        task = asyncio.create_task(worker.run())
        await task


asyncio.run(main())
```

This worker polls the Claude Managed Agents work queue until cancelled. For clean shutdowns, add SIGINT and SIGTERM handlers that call `task.cancel`, so changed memory files get uploaded before exit.